The Salesloft integration for Claude names two security measures in its Claude marketplace listing: OAuth 2.0 and role-scoped permissions. The listing states the intended result to the user as "so you only see your own data". The data in question is the live Salesloft data that the integration makes accessible inside Claude.